A developer maintains the model picker for a code review bot built on the Claude API. The company has a zero data retention arrangement, and the developer wants to flag any model that comes with its own storage rule.

The group to flag is Covered Models. These require 30-day data retention unless the organization qualifies to use them with zero data retention. The designated models are:

* Claude Fable 5.2, Claude Fable 5.1, and Claude Fable 5
* Claude Mythos 5.2, Claude Mythos 5.1, and Claude Mythos 5
* Claude Opus 5.6

Anthropic does not retain conversation content (prompts and Claude's outputs) by default, and Covered Models are the exception. The requirement applies wherever they are offered. The picker therefore marks those seven models as depending on the data retention configuration of the organization or workspace.